Testing a new log parser, a developer at a furniture-rental company tries to trigger a sample staff-access record himself. He sends requests to the Claude Messages API, performs an admin action and reads the audit feed several times, yet no `anthropic_access` activity appears.

Nothing is broken. That activity belongs to Access Transparency, the feature for eligible customers that records Anthropic employees viewing an organization's covered content. It does not record what the organization itself does. The company's API calls, admin actions and Compliance API reads are covered by the standard event types of the Compliance API Activity Feed.

His filter was hiding his own actions because it kept only `anthropic_access`. To follow what colleagues and services do, the parser should read the standard Activity Feed event types, and reserve `anthropic_access` for human views by Anthropic personnel.